Why would an agent product lack both HIPAA Business Associate Agreement (BAA) coverage and Zero Data Retention eligibility? The answer lies in what it stores. Its long-running sessions hold outputs, sandbox state and conversation history on the server side, and they resume cleanly when paused. Only Zero Data Retention has a carve-out, and it applies when the service is self-hosted. This describes the current status of Claude Managed Agents, which is in beta and stateful by design.